Mei is writing a script that posts a before-and-after summary whenever someone changes how her company's tool servers sign people in automatically. It crashes on empty values, and she suspects corrupt data.

The nulls are expected. The Claude Compliance API activity `mcp_server_managed_auth_updated` is recorded when an MCP server's enterprise managed authorization (auto-connect) settings are set, changed or cleared, including when they were supplied while the server was being added or edited.

Fields without a `previous_` prefix describe the settings after the change, and they are null when the server has no managed authorization settings afterwards. Fields with the `previous_` prefix describe the settings before the change, and they are null when the server had none, which is always true for a newly added server. Mei's script must accept null on either side.

```http
GET /v1/compliance/activities?activity_types[]=mcp_server_managed_auth_updated
```